The validation target for a preserved-thinking fix on the Claude API has two parts. Preserved thinking, on models such as Claude Fable 5.1 and Claude Haiku 5.5, ties each `thinking` block to the conversation that produced it. The repaired harness runs the project's eval with `drop_block`, which drops invalidated reasoning instead of failing the request. It passes when the test slice shows no `prefix_binding_mismatch` entries and its score lands within noise of the original harness's baseline. Model-check entries, which concern whether the current model can read a block at all, are counted separately and fall outside that zero.